Managed Agents session budgets and task budgets differ in how firmly they bind. The session budget on Claude Platform is a hard stop measured in dollars, with its amount given in cents ("500" is $5). The task budget, a beta Claude API feature available on some current models and requiring streaming, is advisory. Claude sees it and is steered by it, but nothing halts the model when the figure is reached. Because of that, adherence to a task budget has to be verified on the workload where it will be used.